A chat application that sends only the user's newest line to Claude leaves out the earlier turns, since the Messages API keeps no state by default. The application resends the history and extends it each time. It copies the response's `content` array, without edits, into a message with the role `assistant`, and then it appends the new `user` message. In tool use, `thinking` and `tool_use` blocks are part of that array and must be returned as received.

```json
{"role": "assistant", "content": [{"type": "text", "text": "Hello!"}]}
```